Noor builds an expense assistant whose agent sometimes stops mid-task because a connected tool wants the employee to sign in. Some employees click "No thanks", others close the tab, and she wants her app to report each case properly.

With Claude Managed Agents on Amazon Bedrock (beta header `managed-agents-2026-04-01`), the stop arrives as an `agent.mcp_elicitation` event: an MCP server needs a person to act before it can finish a tool call. Noor's app answers with a `user.mcp_elicitation_response` event that names the elicitation in `mcp_elicitation_id`. Its `response.type` is one of three values:

- `accept`, sent for example when the consent is complete.
- `decline`, when the person said no.
- `cancel`, when the person left without choosing.

"No thanks" maps to `decline` and the closed tab maps to `cancel`. Either answer ends the waiting tool call with an error result.